**After linking accounts to send user profile IDs**

A developer at a company that sells a contract-drafting product runs Claude through two AWS accounts and one Google Cloud project. She wants her requests to carry user profile IDs, which identify the user profiles that her Anthropic organization creates. All three accounts now show **Linked**, and she assumes that nobody needs to hear about it.

One follow-up remains. When you link cloud accounts in Anthropic's Verification Portal in order to send user profile IDs, you tell your Anthropic account team afterward which accounts or projects you linked. For this purpose, the organization to link from is the one that creates your user profiles.

She writes to her account team and names both AWS accounts and the Google Cloud project as the ones she linked.